**Q: How many identities am I approving under domain-restricted sharing for an EFS bucket, and are they all Anthropic's?**

Eight, of which seven are Anthropic's. Domain-restricted sharing limits IAM grants to your Google Cloud organization's members, so customer-owned storage for Enterprise Frontier Safeguards (EFS, in beta) needs these allowed:

```text
anthropic-efs-ingest@anthropic-storage-us.iam.gserviceaccount.com
anthropic-efs-read@anthropic-storage-us.iam.gserviceaccount.com
anthropic-efs-maintenance@anthropic-storage-us.iam.gserviceaccount.com
anthropic-efs-media-erasure@anthropic-storage-us.iam.gserviceaccount.com
anthropic-efs-verify@anthropic-storage-us.iam.gserviceaccount.com
anthropic-efs-transcripts@anthropic-storage-us.iam.gserviceaccount.com
anthropic-efs-review@anthropic-storage-us.iam.gserviceaccount.com
service-123456789012@gs-project-accounts.iam.gserviceaccount.com
```

The eighth entry is yours: it is the Cloud Storage service agent of the project that holds the bucket, and it is the account that uses the bucket's encryption key. Swap `123456789012` for your project's number before you submit the list.